Ben Smith, VP of Engineering at the cybersecurity company Stairwell, pointed to the context window, the amount of input a model can take in at once, when describing Stairwell's experience with Claude. In Anthropic's case study he said: "The context window is so much larger. We can literally take our API responses which were pretty big—probably 30-40,000 characters—and just paste it into Claude."